How long Claude Enterprise chats, files, and projects are kept depends on the organization's retention policy. Once the retention window for a chat has expired, the Compliance API cannot return that chat, and the same is true of a chat removed by a delete call to the Compliance API. Chats in either situation are called hard-deleted.